**File and folder tools in the Files.com MCP connector**

The Files.com MCP connector, which brings a user's Files.com site into Claude, has tools named for files and folders. These include `Copy_File`, `Create_Folder`, `Delete_File` and `Find_File`. Three of the four names refer to a file, with the verbs copy, delete and find, and one refers to creating a folder. Claude can work only with files and folders that the connected account is authorized to use.